**Decision guide: does the Socialinsider plugin fit your task?**

Four questions help in deciding whether Socialinsider, a plugin in the Claude marketplace, matches a piece of social media work. The answers follow the plugin's marketplace listing.

**Is your platform covered?** The plugin offers social media analytics for X, LinkedIn, YouTube, TikTok, Facebook and Instagram. Work on any of these six falls within the scope that the listing states.

**Where will the numbers come from?** They come from your Socialinsider account. The plugin draws its data from that account, so the account is the starting point for the work.

**Which data do you need?** Follower data, reach data and engagement data are the three types that the plugin pulls, and it pulls them live. Compare that list with the figures that your task depends on.

**What do you want Claude to do with the data?** According to the listing, three jobs are open to you after the data has been pulled. To examine a social media profile, have Claude audit it. For a comparison with rivals, ask Claude to benchmark competitors. When you want a summary of a campaign, have Claude recap it.

A task that uses one of the six platforms, relies on engagement, reach or follower data from a Socialinsider account, and calls for an audit, a benchmark or a recap matches what the listing describes.